Profiling showed a museum's audio-guide script generator, built on the Claude API, to be a workload where cheaper model tiers look likely to win. The project lead proposes skipping ahead and starting the tests at the smallest model.

That stretches the profiling beyond its job. In a Claude cost search over model tier × effort, the round-0 diagnostic (output-token share, turns per task and effort sensitivity) decides only where repeat runs get spent. It never decides where the staircase walk enters.

The walk, which steps down a tier when a cell passes the quality floor and right to higher effort when it fails, always enters at the highest cost-plausible new-generation tier at low effort. If the diagnostic favors the bottom rows, the lead should enter at that same cell, expect a quick descent, and hold the repeat budget for the rows below.